A data analyst's agent on the Claude API reasons at length before each database query. The queries return only a few rows, yet the conversation keeps growing, and when he inspects the history most of the bulk is the model's earlier reasoning, which has already done its job.

Those are thinking blocks, the intermediate reasoning that leads up to a tool call. Left alone, they accumulate in the input of every subsequent turn. Context editing, a beta feature of the Claude API enabled with `betas=["context-management-2025-06-27"]` and configured through the `context_management` argument, has an edit for exactly this: `clear_thinking` removes thinking blocks from prior turns. The other clearing edit, `clear_tool_uses`, targets older tool results instead, so it would do little here, where the results are small and the reasoning is what takes up the room.